Where Anthropic acts as the data processor for an organization's Team or Enterprise plan, two of Anthropic's legal documents are not applicable to that use of Claude for Work. They are the Consumer Terms of Service and the Privacy Policy. A member looking for the terms that cover their account should turn to the agreement their organization has with Anthropic.